A dropdown on a real-estate brokerage's internal page lets staff filter Claude usage by model. One option always shows nothing, and the logs contain no errors. Its value was typed as `claude-opus-56` where `claude-opus-5-6` was meant.

Claude Platform's beta Usage and Cost Analytics API doesn't reject a bad filter value. A misspelled `models[]` entry or an unknown ID matches nothing and returns no error, on `/v1/organizations/analytics/usage` and `/v1/organizations/analytics/cost` alike, since every filter works on both endpoints.

An unfiltered request with `group_by[]=model` shows the model values present in the data, which is a safer basis for the dropdown than hand-typed strings.

Claude Enterprise organizations have a further case: a filter on `api_key_id`, `workspace_id` or `service_tier` also matches nothing there, so an empty result from those filters isn't evidence of zero usage.